`claude_ai_skill_creation_enabled` identifies the `ClaudeAISkillCreationEnabled` update in the Claude Compliance API. It reports that the Claude.ai skill creation setting was changed for an organization, and it arrives as an entry in the `updates` array of a `ClaudeOrganizationSettingsUpdated` activity listed by `GET /v1/compliance/activities`. Both of its value fields, `current_value` and `previous_value`, are optional and hold a boolean or null.

```json
{
  "type": "claude_ai_skill_creation_enabled",
  "current_value": false,
  "previous_value": true
}
```